# Decision guide: will the worktree survive deleting a Claude Code session?

A Claude Code background session usually edits files in a git worktree, a separate working directory for the repository. You delete a session with `Ctrl+X` twice in agent view (the `claude agents` screen, in research preview) or with `claude rm <id>`. Ask these questions first to learn what remains on disk.

**Did you create the worktree yourself and start the session inside it?** Then it stays, whichever deletion route you use. You decide whether to keep or remove it.

**Is it a directory Claude created inside your repository that no longer has its `.git` file?** It also stays under both routes, left for you to remove. The worktree's branch remains in the repository, so the commits on that branch are kept.

**Does another session use the same worktree?** You'll see `worktree kept because session <id> also uses it`. The session you deleted leaves the list, while the worktree and its uncommitted changes stay. To get rid of it, let the other session finish, commit and push anything worth keeping, and delete that session too.

**None of the above, and the worktree Claude created has uncommitted changes?** Here the route matters:

| Route | Worktree with uncommitted changes |
| :- | :- |
| `Ctrl+X` twice in agent view | Removed, uncommitted changes included |
| `claude rm <id>` | Kept, and the session row is kept too |

If the edits matter, commit them before pressing `Ctrl+X` twice. If you aren't sure whether uncommitted work exists, `claude rm` is the route that holds on to it.